**I heard Claude finished an entire spelling game for Super Teacher with nothing left to do. True?**

Not quite: the figure was 80% complete. Super Teacher founder Tim Novikoff told the story in Anthropic's case study. An engineer needed a spelling game similar to one he had built years earlier. In Novikoff's words, "Instead of spending weeks coding from scratch, the engineer described what he needed to Claude. Within hours, the game was 80% complete." He said that kind of acceleration lets the team focus on enhancing the educational experience rather than on basic implementation. Code at Super Teacher also needs human review and approval before production.